Effort on Claude Models on Google Cloud (Anthropic managed) controls how many tokens Claude spends in responding. The Messages API and Managed Agents both offer it there, for identical models: Claude Fable 5.2, Claude Mythos 5.2, Claude Fable 5.1, Claude Mythos 5.1, Claude Fable 5, Claude Mythos 5, Claude Opus 5.6, Claude Opus 5.5, Claude Opus 5, Claude Opus 4.8, Claude Opus 4.7, Claude Opus 4.6, Claude Opus 4.5, Claude Sonnet 5.6, Claude Sonnet 5.5, Claude Sonnet 5, Claude Sonnet 4.6 and Claude Haiku 5.5.